The Linked Identity Terms, published at https://www.anthropic.com/legal/linked-identity-terms, are where a developer finds out how the Claude name and logo may be used on the Claude sign-in button. That is the button, labeled with a phrase such as "Continue with Claude", that an application places beside its other sign-in options. It is part of Claude Platform OAuth, which is in beta, can change, and might not be suitable for production use.